Before sacrificing a session volume on a completely full Linux host, a developer at a stop-motion animation studio wants to rescue the storyboards inside. Every attempt to copy them out through a container fails.

That failure is expected: under self-hosted Claude Managed Agents on Docker Compose, copying through a container doesn't work on a full disk. On Linux, with the session's container stopped, the files can be archived directly from the volume's mount point to another disk:

```bash
(umask 077 && sudo tar \
  -C "$(docker volume inspect -f '{{.Mountpoint}}' <volume-name>)" \
  -cf - . > <file-on-another-disk>)
```

This backup is optional, but it must come before removal. The developer checks and unpacks the copy, and then runs `docker volume rm <volume-name>`, which permanently deletes the volume's files.